Outbound traffic from a construction-estimating back end passes through a proxy that blocks unlisted hosts. The developer adding customer-paid Claude usage must tell the network team which addresses to open and fill in a config file.

Claude Platform OAuth, in beta and subject to change, uses four endpoints on `auth.claude.com`:

| Purpose | URL |
| --- | --- |
| Authorization (the approval page) | `https://auth.claude.com/oauth/authorize` |
| Pushed authorization request (PAR) | `https://auth.claude.com/v1/oauth/par` |
| Token | `https://auth.claude.com/v1/oauth/token` |
| Revocation | `https://auth.claude.com/v1/oauth/revoke` |

The approval page's path has no `/v1`, unlike the other three, and it is where the person's browser is sent. A second host is also needed: user profile requests and requests that bill a customer go to the Claude API at `https://api.anthropic.com`.